It is 3 a.m., and a site reliability engineer has just been paged. His first question is which alarms in Grafana are going off at this moment. The grafana-api skill's endpoint reference (grafana plugin, `anthropics/claude-tag-plugins`) sends this question to two read-only, Prometheus-compatible endpoints, since the provisioning endpoints hold only rule definitions.

```
GET /api/prometheus/grafana/api/v1/rules?state=firing
GET /api/prometheus/grafana/api/v1/alerts
```

The `rules` call returns groups and their rules, each with `state` (`firing`, `pending` or `inactive`), `health`, `lastEvaluation` and per-instance `alerts[]`. Its parameters are `dashboard_uid`, `panel_id`, `rule_name` and `state`, which can be repeated. The `alerts` call returns a flat list of active alert instances. If the engineer needs to read an external Alertmanager or Prometheus instead, he replaces `grafana` in the path with that datasource's UID.